The customize skill of the regulatory-legal plugin, in Anthropic's claude-for-legal repository, lists the phrases that call for it. It is meant to be used when a user says "change my [thing]", "add a regulator", "update my watchlist", "edit my threshold" or "customize". Its argument either names a part of the regulatory profile or describes the wanted change, as its argument hint shows:

```yaml
argument-hint: "[section name, or describe what you want to change]"
```